A regional director for a chain of bakeries has a staffing problem. Counter staff are the face of the business, yet they feel out of touch with head office, training is uneven, and people leave quickly. She wonders what kind of software addresses all three issues, and whether any of it works with Claude.

One candidate is Oneteam, which has a listing in the Claude marketplace. Oneteam describes itself as "The modern Employee Experience platform to connect, train, and retain the people who represent your brand every day." Those three verbs match her three concerns: connection, training and retention. The description is Oneteam's own claim about its product. The listing offers a connector, added through its "Add to Claude" link, that gives Claude native access to the user's Oneteam platform, covering areas such as messaging, academy courses, documents, reports, forms and surveys.